**Q: My understanding is that process-letter only knows two letters, first round and final round. Correct?**

A: No, it distinguishes four. The process-letter skill in Anthropic's Investment Banking plugin (repository anthropics/financial-services) names these letter types for sell-side M&A. The initial process letter is sent with the teaser or the Confidential Information Memorandum (CIM) to outline the process and the requirements for an indication of interest (IOI). IOI instructions give the specific requirements for first-round indications of interest. The second round or final bid letter holds instructions for submitting binding offers after diligence. The management meeting invitation sets out logistics for in-person management presentations. Choosing among them is the first step of the workflow.